The Common Room connector, available in the Claude marketplace, lets users filter and sort their contacts from within Claude. Its listing names four attributes for doing so: segment, role, lead score, or website visits. As an example, a user might ask Claude to narrow contacts down to a single role and then order the remaining people by lead score.